**New to IAM. What does a complete policy look like for a pipeline that administers Claude Platform on AWS workspaces but never sends prompts?**

Here is the whole document:

```json
{
  "Version": "2012-10-17",
  "Statement": [
    {
      "Effect": "Allow",
      "Action": [
        "aws-external-anthropic:CreateWorkspace",
        "aws-external-anthropic:GetWorkspace",
        "aws-external-anthropic:ListWorkspaces",
        "aws-external-anthropic:UpdateWorkspace",
        "aws-external-anthropic:ArchiveWorkspace"
      ],
      "Resource": "*"
    }
  ]
}
```

`aws-external-anthropic` is the IAM service prefix for Claude Platform on AWS. The five actions let the role create, read, list, update and archive workspaces, and no inference right is included. Resist narrowing `"Resource": "*"` to a single workspace ARN: `CreateWorkspace` and `ListWorkspaces` are account-scoped, and an ARN on them has no effect.